**Linked billing: what one approval creates**

Linked billing, in beta on the Claude API, moves the cost of a product's Claude API requests onto the customer's own Claude organization. The customer takes part a single time, by approving the product's OAuth app. That approval produces a connection with two ends: the customer's Claude organization, and one of the developer's user profiles, which are the records a developer keeps in their own organization to stand for customers. The feature is part of Claude Platform OAuth, a Beta Service that can change and might not be suitable for production use.